**What was the "Extended" Code with Claude event in London?**

Code with Claude London: Extended was a second event, dated 20 May 2026 and located in London. It was held just for independent developers and early-stage founders, a narrower audience than Code with Claude itself addresses. The programme had three kinds of content: founder stories, builder deep-dives, and laptops-open workshops from Anthropic's Applied AI team. Those were organised as a Founder stage, a Builder stage and a workshop track.